**Q: I'm in-house counsel. Can I ignore the matter-workspace part of gap-surfacer?**

By default, yes. The gap-surfacer skill in the regulatory-legal plugin of Anthropic's claude-for-legal repository checks `## Matter workspaces` in the practice-level CLAUDE.md. For in-house users `Enabled` defaults to `✗`, so practice-level context applies and the matter machinery stays invisible.

If workspaces are enabled and no matter is active, Claude is told to ask which matter the work is for and to have you run `/regulatory-legal:matter-workspace switch <slug>` or say `practice-level`. It then loads the active matter's `matter.md` for context and overrides and writes outputs here:

```
~/.claude/plugins/config/claude-for-legal/regulatory-legal/matters/<matter-slug>/
```

The skill forbids reading another matter's files unless `Cross-matter context` is `on`.